Whether members of a Claude Console organization may rate Workbench responses and pass that feedback to Anthropic is reported by the flag `api_workbench_feedback_collection_enabled`. A different question, whether the Analytics API is turned on, is answered by `analytics_api_enabled`. Both are true/false entries of the `settings` array in the Compliance API's effective organization settings, available at `GET /v1/compliance/organizations/{organization_id}/settings`, and both show the enforced state after all policies are applied.